Keeping a Model Context Protocol (MCP) server inside a private network does not put it out of Claude's reach. Apps and agents built on Claude Platform, and organization members working in claude.ai through Claude Enterprise, can both use such a server once Claude has a path to it. The feature that supplies the path is the MCP tunnel. Access has to be obtained first: Claude Platform offers tunnels as a research preview that you request, and Claude Enterprise customers ask their Anthropic account team.